The improved ticket-classification prompt shown on Anthropic's coding solutions page (claude.com/solutions/coding) has four structural features. It opens with a role: "You are an AI assistant specialized in classifying customer support tickets." It wraps each input placeholder in XML tags:

```
<category_list>
{{CATEGORY_LIST}}
</category_list>

<ticket_content>
{{TICKET_CONTENT}}
</ticket_content>
```

Next it lists steps: carefully read and analyze the ticket, consider how it relates to each category, choose the most appropriate one, and explain the reasoning in detail. Last, it specifies the structure that the response should use.